Hide it on screen and keep it in the request: that is the treatment for refused text that a second model has started over. A chat interface, for example, clears the first attempt at a summary so that the reader sees only the new one, while the stored conversation still holds both versions. The rule comes from Resumable Messages (beta on the Claude API), where restarted text appears after a `fallback` block and the earlier copy must never be deleted from `messages`.